**Does Dreams work with Claude Sonnet 5?**

*Quick check before I plan around it. I'm wondering about Claude Fable 5 too, and whether Dreams is generally available yet.*

Both models are supported. Dreams on the Claude Platform gained support for Claude Fable 5 and Claude Sonnet 5 on July 10, 2026, and Claude Opus 5 joined them on August 1, 2026. On the availability question, Dreams was labeled a research preview in both of those updates, so account for that status when you plan work that uses it with Claude Sonnet 5 or Claude Fable 5.